Section 13 of the GNU General Public License v3.0, "Use with the GNU Affero General Public License," permits linking or combining any work covered by the GPL with a work licensed under version 3 of the Affero license into a single combined work, and conveying the result. The GPL's terms keep applying to the part that is the covered work. The Affero license's own section 13, with its special requirements on interaction through a network, applies to the combination as such. The anthropics/skills repository's THIRD_PARTY_NOTICES.md carries this text for FFmpeg 7.0.2.